**Async tools in Anthropic Ruby SDK 2.19.0**

Async tools entered the Anthropic Ruby SDK in version 2.19.0, released 2026-12-09. The feature added three names: a `status` field on tool results, the `wait_20261101` tool, and `capabilities.async_tools`. Claude Managed Agents received related additions in the same release: `async_tools` on sessions and on deployments, and `permission_policy` on custom tools. The release notes described that last item as Managed Agents custom tool policies.